SuperLawyer, the AI legal assistant from South Korea's Law&Company, uses Claude to streamline five areas of legal work listed in Anthropic's case study. They are legal research and precedent analysis, document drafting and creation, case law summarization, document-based conversation, and regulatory compliance checking. The goal behind the product was to automate routine document work so that legal professionals could focus on high-value tasks.